**Which buttons are left?**

A developer of a ski-resort lift-ticket system is linking an Azure subscription in Anthropic's Verification Portal. The directory admin and the subscription owner ran their commands, and the developer clicked **I've granted access**. What remains is short:

1. Click **Verify**. Verification checks for exactly the setup that the portal showed, so the commands must have been run as given.
2. When the portal says that the account is linked, follow any further prompts.
3. Click **Done**, which opens the account's page, where the status is **Linked**.

Use the same browser throughout, because the portal saves the attempt only in that browser. AWS accounts and Google Cloud projects finish the same way, though the portal can first ask what they're used for. For an error or another status, the Linked cloud accounts troubleshooting page has the fix.